**Catching repeat mistakes and tuning the reviewer**

A mistake flagged twice in review should be caught on every later pull request, so its correction is written, during that second review, into a file that review reads: CLAUDE.md. The same reviews point out when a change has left that file out of date. Monthly, the tech lead rates findings so the reviewer improves and limits how many Nits (minor findings) get reported through the review policy in REVIEW.md, leaving out generated paths and whatever CI enforces already. These steps are part of the PR review play in Anthropic's AI-native SDLC playbook, dated August 21, 2026.